**My older code starts Claude's response for it and sometimes requires a specific tool. I've added `thinking`, and now I see errors or no reasoning at all. Why?**

Both techniques conflict with thinking in the Claude Messages API. Writing the start of Claude's response yourself is a prefill, and requiring a tool is a forced tool call. A request that uses either one has two possible outcomes: it skips thinking, or it returns an error. That matches the two symptoms you describe.

If the reasoning step matters for a request, remove the prefill and the forced tool call from it. If you keep them, don't count on getting thinking in the response, and be ready to handle an error.